The interview-guide-engine skill is one of the skills in Recruiter BFF, a job search plugin in the Claude marketplace. It builds a role-specific interview guide from two inputs, a job posting and the user's own background, and then keeps the guide current round by round. The skill is used when the user mentions an upcoming interview or screen.